**Q: Zoom Video SDK on macOS: SDK calls in one place rather than in each view, right?**

Right. That matches the design guidance in the partner-built Zoom plugin, which lives in Anthropic's knowledge-work-plugins GitHub repository. Its Video SDK skill says for macOS apps: "Centralize SDK access in a coordinator/service boundary." A coordinator or service is the single layer through which the app reaches the Zoom Video SDK. The plugin's own architecture follows the rule with a component named the Session Coordinator. AppKit/SwiftUI views talk to that coordinator, the coordinator calls the Zoom Video SDK for macOS, and the SDK's delegate/event stream returns to the same coordinator.